Rasheed administers the GitHub repository of a robotics group. The engineers want Claude to respond in their issues, but Rasheed writes no code and has never had Claude Code on his machine. He also prefers to read and place every workflow file himself.

Manual setup of the Claude Code GitHub Action suits him. Quick setup depends on running `/install-github-app` from Claude Code, whereas the manual path has Rasheed install the Claude GitHub App, add the authentication secret, and copy the workflow file into the repository on his own. Three situations call for manual setup: not running Claude Code locally, `/install-github-app` failing, and wanting full control of the workflow files. Rasheed matches the first and the third. Manual setup still requires admin access to the repository, just as quick setup does.